**Claude Slides and PowerPoint**

Claude can help with a presentation in two places. Claude Slides builds a deck that opens beside the conversation and is edited there. Separately, when a deck already exists as a PowerPoint file, Claude can work inside PowerPoint itself.

A request for a deck sometimes produces the other kind of output than the one intended, and wording corrects it. Someone who wanted a PowerPoint file and got a deck in Claude can ask for "a .pptx" by name, or can open the deck and use Download. Someone who wanted a deck editable in Claude and got a PowerPoint file can say, "Make this a Slides deck." If that request doesn't work, the next check is whether a deck can be started under Artifacts > Make something new.

Download lists two PowerPoint options, and they differ in their handling of type. One is "PowerPoint, current fonts." The other, "PowerPoint, basic fonts," replaces the deck's fonts with ones that every computer has.

The conversion treats the parts of a deck in three ways:

- **Still editable in PowerPoint:** text boxes, tables, pictures, slide backgrounds and speaker notes.
- **Turned into pictures:** charts, icons and shapes.
- **Left out:** slide transitions and skipped slides, meaning slides marked with Skip slide, which stay in the deck in Claude but are omitted when presenting or downloading.

A colleague who receives the file can therefore retype a heading or change a table, but a chart reaches them as an image.